After adjusting the chart code in the copilot-kit-ag-ui finance assistant, a demo in Anthropic's claude-quickstarts repository, front-end developer Priya wants to see a real conversation draw a chart. She has working Anthropic credentials.

The demo's `verify` skill lays out the check for that case. Provision once with the `ant` CLI, which creates the environment and the agent, then start the dev servers:

```sh
ant apply agents environments
npm run dev
```

Next, open http://localhost:5173 and send a prompt that triggers a visual tool, one of the tools that draw interactive charts in the chat. The skill's example prompt is "show me a growth projection for $500/month at 7%". The last step is to confirm that the chart renders inline in the conversation. This check needs real credentials, because a server started with stub IDs serves everything except a live agent turn.